**Pre-launch checklist: a Python agent with many tool calls on Claude Opus 5.6**

Work through these items before shipping a Messages API agent whose steps depend on tool output. They concern interleaved thinking, the reasoning Claude can do after a tool returns.

**Observe it.** In a test run, call `client.messages.create` with `model="claude-opus-5-6"`, `max_tokens=16000`, `thinking={"type": "adaptive", "display": "summarized"}`, your `tools` and your `messages`. Pass each response to a printer like this one:

```python
def show(response):
    for block in response.content:
        match block.type:
            case "thinking" if block.thinking:
                print(f"Thinking: {block.thinking}")
            case "tool_use":
                print(f"Tool call: {block.name}")
            case "text":
                print(block.text)
```

**Expect reasoning mid-loop.** Thinking blocks can show up in any response of the loop, so code that handles them only in the first response is incomplete.

**Check message order.** A request that returns a result holds the user's question, then an assistant message with the `tool_use` block, then a user message with a `tool_result`. The result's `tool_use_id` equals the call's `id`.

**Return responses intact.** When the next `tool_result` goes out, the assistant message before it must be Claude's entire previous response, thinking blocks included. Look for any filter that keeps only `tool_use` blocks and remove it.

**Revisit output limits.** Tasks with many tool calls are one of the places where interleaved thinking matters. `max_tokens` applies per request, so it does not cap the loop as a whole. A task budget gives Claude a target for the turn.

**Redo the cost estimate.** Each round of thinking is billed as output, and then as input for the remainder of the turn. An estimate that assumes a single round at the start leaves out any later rounds.